Zoom classic OAuth scopes, the legacy scopes for previously created apps, come in three levels according to the zoom-oauth skill of the partner-built Zoom plugin (anthropics/knowledge-work-plugins). User-level scopes give access to an individual user's data. Admin-level scopes give account-wide access and require the admin role. Master-level scopes serve master-sub account setups and require the account owner. The skill points to https://developers.zoom.us/docs/integrations/oauth-scopes/ for the full list.